**Preparing the knowledge base for a Claude and MongoDB RAG chatbot**

Retrieval-augmented generation (RAG) means that a system looks up stored documents and gives them to a model as context for its answer. The Claude Cookbook tutorial "How to build a RAG system using Claude and MongoDB", published March 6, 2024, builds such a system in Python on Google Colab, with tech news articles as the knowledge source.

The articles come from the tech-news-embeddings dataset on Hugging Face, which is split into Parquet files of roughly 45,000 data points each. The notebook lists six file URLs, but only `0000.parquet` is active. The lines for 0001 through 0005 are commented out, and removing the comment marks loads more data.

Credentials stay out of the code. The notebook fetches them from Colab secrets through `userdata.get(...)`, using three names: `HF_TOKEN` for Hugging Face, `VOYAGE_API_KEY` for VoyageAI and `MONGO_URI` for the MongoDB cluster. The helper `download_and_combine_parquet_files`, defined earlier in the notebook, downloads each file with the token and merges the results into one pandas DataFrame.

```python
from google.colab import userdata

parquet_files = [
    "https://huggingface.co/api/datasets/AIatMongoDB/tech-news-embeddings/parquet/default/train/0000.parquet",
]
hf_token = userdata.get("HF_TOKEN")
combined_df = download_and_combine_parquet_files(parquet_files, hf_token)

combined_df = combined_df.drop(columns=["_id"])
combined_df = combined_df.drop(columns=["embedding"])

max_documents = 500
if len(combined_df) > max_documents:
    combined_df = combined_df[:max_documents]
```

Two columns are removed after the download. The `_id` column is not needed by later steps. The `embedding` column holds the dataset's original vectors, which are discarded because the notebook generates new ones with a VoyageAI embedding model. Finally, the DataFrame is cut to 500 rows, a limit chosen for the demo because the VoyageAI API is rate limited.